**Q: I learn best by running something. Is there a working sample of Claude on Apple's Foundation Models framework anywhere?**

Yes, in the package's GitHub repository: https://github.com/anthropics/ClaudeForFoundationModels. That repository holds three things for Claude for Foundation Models, the beta Swift package that lets you use Claude through Apple's `LanguageModelSession`: the source code, a runnable example, and the issue tracker for bug reports. The package requires Xcode 27 (beta) and one of iOS 27, macOS 27, visionOS 27 or watchOS 27. To develop without App Attest, which doesn't work in the Simulator, get a Developer API key scoped to one workspace from the Claude Console.